If the claude.ai page for an existing MCP tunnel has no **Connect tokens** section, that tunnel dates from the research preview. The same conclusion follows when the page displays **Beta token** or a **Beta** badge. Before deploying the tunnel stack for Claude Enterprise with Docker Compose, an engineer who finds one of these signs should first go through Upgrading from research preview.